Looking for existing data to reuse is a common research task, whether the target is Alzheimer's disease RNA-seq datasets, single-cell transcriptomics datasets, or genomic sequencing data on plexiform neurofibromas held in the NF Data Portal. Claude can run searches like these over all of the Synapse.org platform once it has the Synapse.org connector. Some of the data are public, while others need approval from Synapse's governance team before access.